**Seeing `max_tokens`, `tool_use` and `model_context_window_exceeded` on compaction calls. Just retry the same request?**

Change something before you resend, because each of those `stop_reason` values points to a specific cause. All three mean that on-demand compaction (the Claude API beta behind `compact-2026-09-04`) returned a 200 with empty `content` and no summary.

| `stop_reason` | What happened | Change to make |
| --- | --- | --- |
| `"max_tokens"` | The summary got cut off. | Raise `max_tokens`. |
| `"model_context_window_exceeded"` | The summarization prompt had no room. | Shorten `instructions` or send fewer messages. |
| `"tool_use"` | The model called a tool and wrote no summary. | Add `instructions` telling it not to call tools. |

Here `instructions` is the custom summarization prompt inside the `compaction` parameter. These attempts are still billed, and you can also carry on without a summary and compact later.